**`line` field**

`line`, in the Claude API's beta Models API, names the model line that a model belongs to. The current values are `haiku`, `sonnet`, `opus`, `fable` and `mythos`, and more may be added. Claude Opus 4.5 and Claude Opus 4.6 both report `opus`. When a model belongs to no line, the field is `null`, and a line should not be inferred from the model's `id`.

```json
{ "line": "opus" }
```